Support staff at Mei's company look at a job list full of opaque identifiers and keep asking her what each row does and where to see what the helper agents did. She considered maintaining a lookup table by hand.

Because her tool is built on the TypeScript Agent SDK, three fields of `WorkflowOutput`, the result of the `Workflow` tool, cover this. `workflowName` is the `meta.name` from the workflow script. `summary` is a one-line description of what the workflow does. `transcriptDir` is the directory where subagent transcripts are written during execution. All three are optional, so the display needs fallbacks:

```typescript
function row(out: WorkflowOutput) {
  return {
    title: out.workflowName ?? out.taskId,
    about: out.summary ?? "",
    transcripts: out.transcriptDir,
  };
}
```

Here `taskId`, the background task identifier that is always present, stands in when no name comes back.